About 400 tokens are enough, Anthropic claims, to dramatically improve Claude's frontend output across typography, color, motion and backgrounds without bloating context, even when the text is loaded as a skill. The prompt starts by naming the problem:

```
You tend to converge toward generic, "on distribution" outputs.
```

It goes on to say that users call the result the "AI slop" aesthetic and asks for creative, distinctive frontends instead. Anthropic published it as `<frontend_aesthetics>` in the November 12, 2025 article "Improving frontend design through Skills".